The reportlab `TableStyle` example in the pdf skill's REFERENCE.md (Anthropic's anthropics/skills repository) contains eight entries. Five apply to the header row: `BACKGROUND` `colors.grey`, `TEXTCOLOR` `colors.whitesmoke`, `FONTNAME` `'Helvetica-Bold'`, `FONTSIZE` 14 and `BOTTOMPADDING` 12. One sets the body rows' `BACKGROUND` to `colors.beige`. The remaining two, `ALIGN` `'CENTER'` and a `GRID` with values `1` and `colors.black`, cover all cells. The `colors` module is imported from `reportlab.lib`.

```python
from reportlab.lib import colors

table.setStyle(TableStyle([
    ('BACKGROUND', (0, 0), (-1, 0), colors.grey),
    ('TEXTCOLOR', (0, 0), (-1, 0), colors.whitesmoke),
    ('ALIGN', (0, 0), (-1, -1), 'CENTER'),
    ('FONTNAME', (0, 0), (-1, 0), 'Helvetica-Bold'),
    ('FONTSIZE', (0, 0), (-1, 0), 14),
    ('BOTTOMPADDING', (0, 0), (-1, 0), 12),
    ('BACKGROUND', (0, 1), (-1, -1), colors.beige),
    ('GRID', (0, 0), (-1, -1), 1, colors.black)
]))
```